Interactive charts appear inline in the chat of Anthropic's copilot-kit-ag-ui quickstart when the finance agent calls one of four visual tools: payoff timeline, growth projection, budget breakdown or scenario comparison. Each call travels to the browser as `TOOL_CALL_*` events, and CopilotKit's `useRenderTool` turns it into a React component. Meanwhile the handler's ack goes back to the Managed Agents session, so the turn continues. Per-session registration, streaming and the ack are all done by the `@ag-ui/claude-managed-agents` adapter, which receives the four tools as `backendTools`.